Claude Opus 4.7 was, in Anthropic's description, its strongest generally available model to date for coding, enterprise workflows and long-running agentic tasks. The claim appears in "Best practices for using Claude Opus 4.7 with Claude Code", an article dated April 16, 2026. Anthropic said there that Opus 4.7 handles ambiguity better than Opus 4.6 and is much more capable at finding bugs and reviewing code. It also said the model carries context across sessions more reliably and can reason through ambiguous tasks with less direction.